**Finding the rules for extension settings in an MCP Bundle**

While declaring settings for a Claude Desktop extension packaged as an MCP Bundle (`.mcpb`), a developer may need to know which configuration types exist, how values are validated, how sensitive data is handled, or how multi-select works. All of these, along with the complete `user_config` schema for `manifest.json`, are explained under user configuration in the MCPB Manifest Spec, kept in the `modelcontextprotocol/mcpb` repository on GitHub.